**Q: Our general counsel worries that Claude for legal teams is pitched as taking over lawyers' decisions. How does Anthropic actually describe the split of work?**

Anthropic positions Claude as doing the first pass and leaves the decisions with the legal team. Its Claude for legal teams page puts it this way: "Claude handles the first pass on contracts, regulatory change, and renewals, so your team can spend its time on the decisions that need a lawyer." Three areas of first-pass work are named there, which are contracts, regulatory change, and renewals. The stated purpose is to free the team's time for the decisions that require a lawyer.